**`/usage` per-category breakdown**

`/usage` in Claude Code gained a per-category breakdown in version 2.1.149, released May 22, 2026. The breakdown showed what was driving usage against a user's limits. It covered skills, subagents and plugins, and it also gave a cost for each individual MCP (Model Context Protocol) server.